So that Claude asks before making irreversible changes to data in AGRI, the cloud farm-management platform, delete tools such as `agri_delete_harvest_tags` carry a destructive marking, while read tools carry a read-only marking. This arrangement is described in the Claude marketplace listing for agri-mcp.tcit.cl, the connector through which Claude works inside a user's AGRI environment.